# Preflight checklist for a pipeline that grants Claude Tag Bundles

Granting teams their tools from a pipeline is one of the uses for Bundles in the Claude Tag API, which is in beta and limited to Claude Enterprise organizations. A Bundle is a named set of access that Claude can use in a Slack channel or workspace once it's attached there. Check these points before writing the pipeline.

1. **Map each step to an available operation.** The Bundle endpoints list, get, update, attach and detach Bundles. Organization owners and Claude Tag admins create Bundles in claude.ai, and Bundles can be deleted only there.
2. **Give some Bundles a manual path.** The API can't change certain Bundles. A person edits their contents in claude.ai.
3. **Leave on-call attachments out.** The Bundle that belongs to an on-call setup can be neither attached nor detached through the API. In a channel or workspace that the on-call setup manages, the API can't change attachments either.
4. **Keep secret reads out of the plan.** A Bundle can hold credentials for outside services, but no endpoint returns a credential's secret. A step that copies a secret from one Bundle by reading it has nothing to call.
5. **Flag shared channels.** When a channel is shared with another workspace, the set of Bundles that applies there changes.
6. **Know where changes are recorded.** A change to a Bundle records Claude Tag Activity Feed events.
7. **Provision scopes.** The Enterprise Admin API key in `ANTHROPIC_API_KEY` needs `read:claude_tag` for reads and `write:claude_tag` for changes.